# Worked example: two customers, one container, Python Claude Agent SDK

A team runs a code-summarizing agent for two tenants, `acme` and `globex`, in a single container. With default options, the Claude Agent SDK reads settings and `CLAUDE.md` memory files from disk, so context belonging to `acme` could leak into a `globex` session. The team sends all calls through one function:

```python
import asyncio
from claude_agent_sdk import query, ClaudeAgentOptions


async def run(prompt: str, tenant_dir: str, config_dir: str):
    async for message in query(
        prompt=prompt,
        options=ClaudeAgentOptions(
            cwd=tenant_dir,
            setting_sources=[],
            env={
                "CLAUDE_CONFIG_DIR": config_dir,
                "CLAUDE_CODE_DISABLE_AUTO_MEMORY": "1",
            },
        ),
    ):
        print(message)


asyncio.run(run("Summarize the files in this directory", "/work/acme", "/config/acme"))
```

Calls for `globex` use `/work/globex` and `/config/globex`, and neither tenant can read the other's paths. The same options in the TypeScript Agent SDK are:

```typescript
query({
  prompt,
  options: {
    cwd: tenantDir,
    settingSources: [],
    env: {
      ...process.env,
      CLAUDE_CONFIG_DIR: configDir,
      CLAUDE_CODE_DISABLE_AUTO_MEMORY: "1",
    },
  },
});
```

Next the team decides how to handle transcripts. At this point `/config/acme` serves only `/work/acme` and no `SessionStore` is passed, so they may add `CLAUDE_CODE_PROJECT_DIR_NAME` to `env` to keep the transcript paths under the config directory short. That variable needs Python Agent SDK v0.2.140 or later (v0.3.234 or later for TypeScript).

Later, customers ask to resume sessions after a container restart, so the team adds a `SessionStore`, an adapter that mirrors transcripts to durable storage. The condition for `CLAUDE_CODE_PROJECT_DIR_NAME` no longer holds. A new requirement applies instead: each tenant needs its own location in the store, so the adapter uses one key prefix for `acme` and another for `globex`.